Model support for interleaved thinking (reasoning between tool calls) on Claude Platform, grouped by family:

- Fable: `claude-fable-5-2`, `claude-fable-5-1`, `claude-fable-5`
- Mythos: `claude-mythos-5-2`, `claude-mythos-5-1`, `claude-mythos-5`, `claude-mythos-preview`
- Opus: `claude-opus-5-6`, `claude-opus-5-5`, `claude-opus-5`, `claude-opus-4-8`, `claude-opus-4-7`, `claude-opus-4-6`, `claude-opus-4-5-20251101`
- Sonnet: `claude-sonnet-5-6`, `claude-sonnet-5-5`, `claude-sonnet-5`, `claude-sonnet-4-6`
- Haiku: `claude-haiku-5-5`, `claude-haiku-4-5-20251001`

Two entries are conditional. Claude Opus 4.5 and Claude Haiku 4.5 interleave only with the deprecated extended thinking and the beta.